Suppose an agent in Claude Managed Agents (beta) declares a Model Context Protocol (MCP) server with the `url` `https://api.githubcopilot.com/mcp/`, and the vault credential's `mcp_server_url` omits the final slash or capitalizes the host. The credential still matches, as it would with a default port written out. Changing the path, the subdomain, or using a non-default port breaks the match. The reason is that both URLs are normalized first: default ports and trailing slashes are stripped, and scheme and host are lowercased.